`max_uses_exceeded` is the error code that the Claude Messages API places in a `web_search_tool_result` block when Claude calls web search directly more often than the tool's `max_uses` limit permits. It describes the direct-call case. When the searches come from code execution, as with dynamic filtering (code that filters results, on `web_search_20260209` and later), going over the limit makes the code execution run end with an error.